`strictPluginOnlyCustomization` is the Claude Code managed setting for customization lockdown. It blocks skills, agents, hooks, and MCP servers that come from user and project sources. Administrators should note one side effect: when skills are locked this way, the skills that developers enable on claude.ai stop syncing to Claude Code as well. As a managed setting, it is organization policy rather than local developer configuration.